**We already have an OAuth client ID and secret issued for our app. I thought the MCP Inspector only did dynamic registration. Can it use ours?**

Yes, dynamic client registration is only one of four options. The MCP Inspector presents itself to the authorization server through whichever mechanism you have configured:

- Dynamic client registration.
- A pre-registered static client, passed with `--client-id` and `--client-secret`.
- A Client ID Metadata Document, whose URL you pass with `--client-metadata-url`.
- An enterprise-managed IdP (identity provider).

Your case is the second one, so supply the credentials you were issued through `--client-id` and `--client-secret`. This identification step takes place after the Inspector has discovered the authorization server and before it opens the browser for sign-in.